**Q: Is the object from `generateToolResponse()` a throwaway copy? I'm worried my changes to it never reach Claude.**

They do reach Claude. In the TypeScript SDK's beta tool runner (`client.beta.messages.toolRunner`, which executes tools and manages the conversation for you), `await runner.generateToolResponse()` returns the runner's own cached tool response. Mutate it where it is. The runner then appends the assistant message and your mutated response automatically, and you don't need to call `pushMessages`.

```typescript
for await (const message of runner) {
  const result =
    message.stop_reason === "tool_use" ? await runner.generateToolResponse() : null;

  if (result && typeof result.content !== "string") {
    for (const block of result.content) {
      if (block.type === "tool_result") {
        block.cache_control = { type: "ephemeral" };
      }
    }
  }
}
```

Here the edit adds `cache_control`, which enables prompt caching on the result.